**Expense actions in the Navan plugin for Claude**

Navan's plugin for Claude is not limited to reading and analyzing data. Its Claude marketplace listing states: "Take action on expenses (approving, rejecting, or requesting more info)." That gives a user three named responses to an expense, which are to approve it, to reject it, or to ask for more information about it. The listing says that this, like the plugin's travel and analysis functions, happens via Claude.